Holding any role on a self-hosted Claude Managed Agents server is, by default, enough to create agents and vaults and thereby decide which scope gets requested. What actually bounds the resulting OAuth token is the authorization server, and its rules let other agents in whenever they cover more than a single agent. Weigh this before you set up workload authorization grants, the beta feature that trades a signed JWT for each agent's access token.